**How vault credentials behave in Claude Managed Agents**

Vault credentials, added with `vaults.credentials.create()`, are the stored secrets that Claude Managed Agents sessions authenticate with. They are write-only, so a stored value cannot be read back. Credentials for MCP servers have two further properties: each one is matched to its MCP server by URL, and it refreshes automatically without the developer renewing it by hand.